The `thread` field on a Claude API request signals a message thread, the feature that lets each call after a conversation's first send just the new messages. Developers do not always write that field by hand. Some SDK helpers and tool runners add it on their own, so searching the codebase for `thread` can turn up nothing while the feature is active. The reliable check is to look at a request in the form it leaves the application.